`client.organization.service_accounts` manages an organization's service accounts in the Anthropic Python SDK. `create(**params)` sends POST /v1/organizations/service_accounts, `retrieve(service_account_id)` sends GET /v1/organizations/service_accounts/{service_account_id}, and `update(service_account_id, **params)` sends POST to the same ID path. Each of these returns a `ServiceAccount`. `list(**params)` sends GET /v1/organizations/service_accounts and returns `SyncPageCursor[ServiceAccount]`. The code uses `client` for the SDK client and `params` for request parameters.

```python
account = client.organization.service_accounts.create(**params)
account = client.organization.service_accounts.retrieve(service_account_id)
account = client.organization.service_accounts.update(service_account_id, **params)
page = client.organization.service_accounts.list(**params)
```